**Q: On my Windows laptop, Claude Desktop's SSH error details say `its token file could not be written`. I have no idea what file it means or where it goes. What should I do?**

Try the connection again. That is the step for this message.

The text appears on Windows, on the `What failed:` line under **View details** for the card "Claude's SSH sign-in helper isn't working on this computer". The helper is a program that shows the OpenSSH client's prompts, such as a request for a password. This message means that Claude Desktop couldn't write a file under your `%TEMP%` folder.

Even if the card says to reinstall, don't uninstall or reset the MSIX package on Windows, because that can delete data kept in the package.